Luca is a Global Administrator hired by a law office to manage its Microsoft tenant. He has no Claude account, and the office wants Claude connected to its mail and documents. He can begin approving the Microsoft 365 connector by adding its two apps through Microsoft Graph Explorer.

He signs in to Graph Explorer and first consents to the `Application.ReadWrite.All` permission, which the requests need. This request adds M365 MCP Client for Claude:

```http
POST https://graph.microsoft.com/v1.0/servicePrincipals

{"appId": "08ad6f98-a4f8-4635-bb8d-f1a3044760f0"}
```

The next one adds M365 MCP Server for Claude:

```http
POST https://graph.microsoft.com/v1.0/servicePrincipals

{"appId": "07c030f6-5743-41b7-ba00-0a6e85f37c17"}
```

Adding the apps is only the first step. Luca still has to open the admin consent link for each app, review the permissions, and accept before people can connect.